**A book title that nobody can find**

Dmitri, a freelance editor, asked an AI for further reading on a topic and spent half an hour hunting for one of the suggested books without success. A friend shrugs and says the AI "hallucinated." Dmitri wants to know what that word really means and how to catch trouble earlier.

Claude Academy's "Why do AI models hallucinate?" covers three things he is after. It explains what AI researchers mean when they talk about hallucination in AI models. It explains why hallucination may occur. It also gives tactics a person can use to spot it in their own conversations, which is the practical piece for an editor who checks text all day. Dmitri will find it under "Capabilities and limitations" in Claude Academy's "How AI works" collection.